Comparing an old and a new version of a file involves more than counting changed lines in one example from the plugin-dev plugin (anthropics/claude-plugins-official). Claude is also asked to identify breaking changes, new features, bug fixes and refactoring, to describe the impact on other components, and to recommend review focus, testing and documentation updates, all as a structured report. The Claude Code slash command is `/compare-files`, which references its two file arguments with `@$1` and `@$2`:

```markdown
---
description: Compare two files
argument-hint: [file1] [file2]
---

Compare @$1 with @$2
```